# The structure of the Claude for Healthcare plugin

Anthropic publishes Claude for Healthcare as one plugin in the GitHub repository `anthropics/healthcare`. The bundle serves payers, providers, pharma users, researchers and general engineers together. This arrangement stays cheap, according to the plugin's README, because a skill loads only when it is relevant. A user installs the plugin once and draws on the parts that apply.

Three directories divide the plugin's contents by role. The `skills/` directory holds procedures that Claude reads, made up of steps, templates and domain reasoning. The `agents/` directory holds specialists, and both skills and workflows delegate narrow judgments to them. The `workflows/` directory holds pipeline jobs that fan out, verify and then roll up, and these are run via `/workflows`.

One entry in the first directory shows what a skill can cover. The `skills/fraud-detection` skill, intended for payers, detects fraud, waste and abuse (FWA). The README summarizes it as a "22-detector deterministic sweep + LLM adjudication + investigator packets." The skill therefore pairs a fixed set of deterministic detectors with the judgment of a large language model (LLM), and it adds packets for investigators.

The contents of the plugin are expected to grow. The README states that components land in the plugin as they pass internal evals, and it named three as coming next: appeal letters, coding validation and denial-backlog triage. The plugin is marked experimental and under active development, and its README says it is not validated for clinical use.